# Explainer: the organization-day, and what it shows about cached agent traffic

An agent loop sends a growing prompt again and again as it calls tools, so prompt caching can serve most of each request from a stored prefix. Measuring this across the Claude API raises a counting problem: the API has no conversation identifier, so conversation length cannot be read off directly.

Anthropic's August 2026 statistics use a stand-in, one organization's usage on one day. That organization-day is labeled an agent loop when four tests pass:

- Its requests carry tool definitions and tool results.
- Its prompts hold 9 or more prior tool calls on average.
- Caching was used.
- It made at least 10 such requests.

For the 14 days ending August 23, 2026, counting only the direct first-party API product and excluding Anthropic-internal organizations, cache reads made up this share of input tokens:

| Group | Cache-read share |
| --- | --- |
| Median | 84.2% |
| Upper quartile | 91.7% |
| Top decile, coding | 95.9% or more |
| Top decile, support, research, data, other | 94.2% to 94.8% |

About 72% of coding organization-days read at least 80%. A separate six-hour sample looked at individual coding requests with 25 or more prior tool calls: 92% of input was read, 7% was written, and under 1% went uncached.

These shares count tokens. Dollar figures come from a controlled triage job that used the 5-minute cache with no pauses. A 40-request conversation cost $0.51 USD on Claude Sonnet 5.5, a factor of 7.3 below the $3.70 USD obtained by re-pricing every recorded input token at the input price with output unchanged. Claude Opus 5.5 at `medium` effort cost $1.02 USD against $6.93 USD, a factor of 6.8.